The architecture notes for an aging warehouse system are in one wiki, the acceptance rules in a shared document and the review rules in email, and a platform engineer has to decide where all of it belongs before agents begin. In "How to prepare for AI-driven code modernization projects" (September 23, 2026), Anthropic's engineers recommend putting everything the Claude Code workflow may need on the file system or over MCP, where Claude can reach it. That covers the target (the end state), the certificate (conditions a change must meet to be correct), the promotion policy (how certified changes reach production), the codebase, documentation, and whatever data sources or tooling the certificate requires. The article itself can also be given to Claude as context. Together these form the project's central knowledge base, and the authors say that with it in place, "building the modernization workflow is the easy part."